# Glossary of terms used when setting up the Compliance API

**Parent organization.** The single organization at the top of a Claude Enterprise tenant. Identity, SSO and SCIM for the whole tenant are centralized there. It holds no workloads, no Claude API keys and no Admin API keys, and it does not show up in Claude Console (`platform.claude.com`).

**Linked organization.** A workload organization that sits beneath a parent organization. It can be a claude.ai organization or a Claude Console organization. The Compliance API is switched on once at the parent level, and every linked organization of either kind receives it from there.

**Enterprise Frontier Safeguards (EFS).** An organization that accepts the EFS and Enterprise Data Controls terms has the Compliance API turned on by that acceptance. A linked Claude Console organization without EFS has nothing to turn on in Claude Console, so it asks whoever manages the parent organization or contacts its account team.

**Compliance Access Key.** A key beginning `sk-ant-api01-`. It works with all Compliance API endpoints except parts of the Safety Cases API. It is created in claude.ai, on the **API** page under **Organization settings** (`claude.ai/admin-settings/api-access`), and not in Claude Console.

**Console Admin API key.** A key beginning `sk-ant-admin01-`. It serves the Admin API, and within the Compliance API it reaches the Activity Feed and Safety Cases. For Safety Cases, it has to be created while the Safety Cases API is available.

**Claude API key.** A key beginning `sk-ant-api03-`, used to call Claude models. The Compliance API does not work with it.

**Analytics API key.** A key for the Claude Enterprise Analytics API. It comes from the same claude.ai API settings page as a Compliance Access Key, but it does not work with the Compliance API.